Three hundred Slack channels took the new setting, and four refused it. The platform team at an insurance group had scripted a rollout that makes Claude answer only when someone @-mentions it, and the four failures all came back as `400`.

The script writes `reply_mode`, the Claude Tag setting for how Claude takes part in a channel, through the Claude Tag API, a beta for Claude Enterprise organizations only. Some channels can't store any reply mode at all. That group can include a channel stored under an Enterprise Grid's ID. Any value other than `null` sent to such a channel is refused with `400`.

These channels keep whichever mode people choose in Slack. To change how Claude participates there, the team asks someone in each channel to pick the mode in Slack, and it leaves `reply_mode` out of the script's requests for those channels.